**My `marketplace.json` sits in `.claude-plugin/`, so I wrote the plugin path with `..` to climb out. Will Claude Code's validator flag that, and does it care about names too?**

Yes to both. `claude plugin validate` reports a relative `source` that contains `..`, with a message that begins `Path contains "..": ./../plugins/my-first-plugin` for that example path. The `source` field says where Claude Code fetches a plugin from, and a relative path starts at the marketplace root, the directory that contains `.claude-plugin/`. You don't need to climb out of anything. For a plugin in `my-marketplace/plugins/my-first-plugin`, write `"./plugins/my-first-plugin"`.

The same command also reports a marketplace name or a plugin name that breaks the naming rules. One name problem it misses is an exact official marketplace name, which passes validation and is refused when you add the marketplace.